**Threat model: text that reaches an agent in Claude Managed Agents**

*System under review.* An agent browses the web, calls a GitHub MCP server and takes requests typed by members of the public. Some of its tools use the `auto` permission policy, under which the server evaluates each call instead of asking the client.

*Entry point 1: the intent channels.* The evaluation takes the text of `user.message` events and the description of a `user.define_outcome` event as the developer's intent. Words placed there can win approval for a call that would otherwise be denied, although certain calls stay high-risk whatever is written. A stranger's request relayed through either channel gets the same standing.

*Entry point 2: everything else.* Tool results, fetched webpages, MCP server responses and messages between session threads do not count as intent. The server assesses session content and does not follow it as instructions. It still reads this content, and wording inside it can tilt a decision, even toward allowing a call.

*Mitigation A.* Any tool that the end user should not run unreviewed gets `always_ask`. A `configs` entry overrides the toolset default for one tool:

```json
{
  "type": "agent_toolset_20260401",
  "default_config": { "permission_policy": { "type": "auto" } },
  "configs": [
    { "name": "bash", "permission_policy": { "type": "always_ask" } },
    { "name": "web_fetch", "enabled": false },
    { "name": "web_search", "enabled": false }
  ]
}
```

*Mitigation B.* The server declared as `"mcp_servers": [{ "type": "url", "name": "github", "url": "https://mcp.example.com/github" }]` is granted by a `tools` entry with `"type": "mcp_toolset"` and `"mcp_server_name": "github"`. That entry's `default_config` holds the `permission_policy`. Putting `auto` there would let calls to the third-party service run without review, so this system keeps the `always_ask` default of MCP toolsets.